**Q: My plan for finding Azure-hosting gaps in Claude on Microsoft Foundry is to run our test suite and watch for failed requests. Will that catch everything?**

It will miss at least one case. Unsupported features such as the Files API or code execution do fail visibly on an Azure-hosted deployment, with `400 Bad Request`. Images from MCP tools are handled differently: the deployment replaces them with text and returns no error. If your workflow depends on Claude seeing a picture from an MCP tool, an error-only check won't reveal the substitution.

Claude Code is another place where a limitation may not surface as a failure. It detects deployments hosted on Azure and adapts its feature set automatically.